**Q: I run Claude Code in fullscreen mode and keep clicking things by accident. Can I turn the mouse off but still scroll with the wheel?**

Yes. Claude Code 2.1.195 added an environment variable for this, `CLAUDE_CODE_DISABLE_MOUSE_CLICKS`. It disables mouse click, drag and hover in fullscreen mode while keeping wheel scroll working.

Select menus in fullscreen mode became clickable a few releases earlier. Claude Code 2.1.187 added mouse click support to them, including permission prompts, `/model`, `/config` and others. If stray clicks are landing on those menus, the variable from 2.1.195 switches clicking off and leaves you the scroll wheel.